**Q: What's the full permission map for skills? I can't tell where the version endpoints land.**

Claude Models on Google Cloud (Anthropic managed) uses five permissions for skills. `skills.create`, `skills.update`, and `skills.delete` belong only to Claude Admin and Claude User. `skills.get` and `skills.list` belong to those two roles and to Claude Viewer.

Reading versions always falls under `skills.get`, which authorizes four routes:

```
GET /v1/skills/{skill_id}
GET /v1/skills/{skill_id}/versions
GET /v1/skills/{skill_id}/versions/{version}
GET /v1/skills/{skill_id}/versions/{version}/content
```

The second route lists versions, yet it needs `skills.get` rather than `skills.list`, which covers only `GET /v1/skills`. Creating or deleting a version needs `skills.update`.